Getting a Claude Agent SDK agent to execute a particular Python script can be done with a plain-language request in `agent.query` that identifies the script and gives the numbers, here a total runway and a monthly burn. The Claude Cookbook's chief of staff tutorial, published September 12, 2025, pairs that request with options listing the Bash and Read tools, set through `allowed_tools`.

```python
from claude_agent_sdk import ClaudeAgentOptions, ClaudeSDKClient

messages = []
async with ClaudeSDKClient(
    options=ClaudeAgentOptions(
        model="claude-opus-5-5",
        allowed_tools=["Bash", "Read"],
        cwd="chief_of_staff_agent",
        setting_sources=["project"],
    )
) as agent:
    await agent.query(
        "Use your simple calculation script with a total runway of 2904829 and a monthly burn of 121938."
    )
    async for msg in agent.receive_response():
        messages.append(msg)
```